Farah builds planning tools for an event agency. Her agent keeps current documents in one folder and retired ones in a folder with a similar name, and she expected one filtered request to return both. Only `/notes/todo.md` came back, while `/notes-archive/todo.md` was missing.

That result is the intended behavior of `path_prefix` on List Memories, the beta Claude API endpoint that lists the text documents, called memories, in a memory store. The prefix has to end with `/`, and it is compared against whole path segments. The prefix `/notes/` therefore matches `/notes/todo.md` and does not match `/notes-archive/todo.md`, because `notes-archive` is a different segment.

Dropping the slash is no fix, since the trailing `/` is required. Farah can send a second request with `path_prefix=/notes-archive/`, or omit the parameter to list the whole store. The value shows up in request URLs, so secrets and personally identifiable information stay out of it.